SDK language matters when an application needs a helper to answer a Managed Agents session's custom tool calls. Go, Python and TypeScript are the three Claude SDKs that provide one. The C#, Java, PHP and Ruby SDKs include the general tool runner but are not listed as having this session helper. The helper executes the developer's tools, leaves the agent loop to the session, and is called the session tool runner. It is in beta whichever Claude model is used, and Managed Agents support covers Claude Platform on AWS and the Claude API.